**An allowed domain that doesn't cover its subdomains**

Yuki, a platform engineer, allowed `example.com` and `*.github.io` for her team. Claude still can't open `status.example.com` or a teammate's project page.

Both failures come from the entry rules for the built-in browser's domain lists in Claude Desktop on third-party (3P). A hostname entry also covers its `www.` form but no other subdomain, so `example.com` reaches `www.example.com` and stops there. A `*.` wildcard covers every subdomain but not the bare domain. To get both, Yuki lists two entries:

```json
{
  "builtinBrowserAllowedDomains": ["example.com", "*.example.com"]
}
```

The other entry fails for a different reason. In `builtinBrowserAllowedDomains`, the list of sites that Claude can open when `builtinBrowserDefaultDomainPolicy` is `block`, the app ignores a wildcard on a public suffix, such as `*.github.io` or `*.co.uk`. Yuki has to list the teammate's site by its own hostname.